**Q: I'm new to the Deal Desk workshop and found tessaro.md in the seed folder. Is Tessaro Controls a real acquisition I should look up?**

No, all companies and financials in Deal Desk are fictitious. The file `production-ready-agent/seed/memories/tessaro.md` in the anthropics/cwc-workshops GitHub repository is a seed memory entry for the Deal Desk workshop, a multi-agent M&A research app built on the Claude Managed Agents API.

The entry is a prior-deal record, headed "Tessaro Controls - CLOSED (2024)". It describes an invented mid-market PLC/SCADA vendor with $42M in revenue, acquired at 8.9x EV/EBITDA, and ends with a lesson. The record is meant for the app's memory store, from which the coordinator agent (the agent that delegates to four research sub-agents) reads prior-deal lessons.